The TTL of the automatic breakpoint that the Claude API places on server tool results, such as those from web search, is always the default 5 minutes. A TTL set on your own `cache_control` markers doesn't alter it. The response `usage` reports these writes under `cache_creation.ephemeral_5m_input_tokens`, which means 5-minute cache writes can appear even if all your markers use a 1-hour TTL.